A real-estate listing writer bills Claude usage to each agency. Its first token exchange works, but every renewal fails, because a shared helper attaches the originally requested permissions to each call.

In the Claude Platform OAuth beta, that produces `invalid_scope`. A billing connection, one approved with the `billing:attribution` scope, must be refreshed without a `scope` parameter. The refresh carries `grant_type` set to `refresh_token`, the `refresh_token`, and the client authentication parameters, so the helper has to drop `scope`.

The pushed authorization request (PAR) and token endpoints return `invalid_scope` in three cases:

- The app isn't allowed the scope.
- A billing connection's refresh included `scope`.
- `billing:attribution` was removed from the app.

The third case has a side effect: a code exchange that hits it also uses up the authorization code, so that code can't be exchanged later.